Handing a conversation to an older model, continuing it from an unlinked account, and rewriting its earlier turns all run into the Claude API rules for thinking blocks on Claude Opus 5.6 and Claude Sonnet 5.6. Blocks from these models do not carry to earlier models. They function only in the producing account or an account linked to it. Edits to past turns fall under the history-editing check, enforced for all accounts. One generation back, Claude Opus 5.5 and Claude Sonnet 5.5 tie each thinking block to its model and its conversation.